**Same accuracy for 22% to 30% less, without delegation**

Does splitting difficult web research across two models lower the bill? On the full BrowseComp set, which is harder than the routine problems where delegation saved money, Anthropic found the opposite. Equal accuracy was available at 22% to 30% lower cost from Claude Fable 5 running by itself. The costlier option was the orchestrator configuration measured on that set, an instance of the Claude Platform's multimodel strategy in which a lead model passes work to a worker model.